**If my analysis needs a Python package that isn't there, Claude can just install it in the sandbox, right?**

It can't. The container behind the Claude API's code execution tool has internet access completely disabled for security, and outbound network requests aren't allowed. With no network, Claude has no way to download or install extra packages at runtime, so the pre-installed libraries are the whole set available.

Plan the task around what ships in the container, which includes pandas, numpy, scipy, scikit-learn, statsmodels, matplotlib, seaborn and sympy, among others. The same restriction means code running in the container can't call an external API or download a dataset from a URL.